**I read somewhere that API keys are off the table for sandbox workers on AWS. True?**

That's only partly right. What doesn't work on Claude Platform on AWS is an environment key generated in the Claude Console. A key from the AWS side is a different matter: a Claude Managed Agents (beta) self-hosted worker, the process that runs the agent's tool calls on your infrastructure, can authenticate there with an API key generated in the AWS Console.

AWS IAM with SigV4 is the other method, so you have two to choose from. When you look at a key for this worker, check which console issued it: the AWS Console is the right origin on this platform.